# Worked example: a screen-share handler for the Zoom Video SDK on Windows

An app needs to show a remote participant's shared screen in a window, `shareHwnd`, and release that window when sharing ends. The Zoom plugin in Anthropic's knowledge-work-plugins repository handles both cases in the `onUserShareStatusChanged` callback.

```cpp
void onUserShareStatusChanged(IZoomVideoSDKShareHelper* pShareHelper,
                               IZoomVideoSDKUser* pUser,
                               IZoomVideoSDKShareAction* pShareAction) {
    if (!pShareAction) return;

    ZoomVideoSDKShareStatus status = pShareAction->getShareStatus();

    if (status == ZoomVideoSDKShareStatus_Start ||
        status == ZoomVideoSDKShareStatus_Resume) {
        IZoomVideoSDKCanvas* shareCanvas = pShareAction->getShareCanvas();
        if (shareCanvas) {
            shareCanvas->subscribeWithView(shareHwnd, ZoomVideoSDKVideoAspect_Original);
        }
    }
    else if (status == ZoomVideoSDKShareStatus_Stop) {
        IZoomVideoSDKCanvas* shareCanvas = pShareAction->getShareCanvas();
        if (shareCanvas) {
            shareCanvas->unSubscribeWithView(shareHwnd);
        }
    }
}
```

Three arguments arrive: a share helper, a user and a share action. The handler's work runs through the third. If `pShareAction` is null the function exits at once, and otherwise `getShareStatus()` reports the share's state.

A start and a resume are treated alike. This version uses the Canvas API, in which the SDK renders into the window. An app that prefers to render frames itself would use the Raw Data Pipe in that branch:

```cpp
IZoomVideoSDKRawDataPipe* sharePipe = pShareAction->getSharePipe();
sharePipe->subscribe(ZoomVideoSDKResolution_720P, myDelegate);
```

The stop branch asks the share action for its canvas again and calls `unSubscribeWithView` with the same window handle.

Both branches test `shareCanvas` before calling a method on it. That follows a general rule in the plugin's guide, which is to check SDK objects for `nullptr` before use. The rule covers camera video too: an app should call `subscribeWithView(hwnd, aspect, resolution)` only when `user->GetVideoCanvas()` has returned a non-null `IZoomVideoSDKCanvas*`.